**EndConversation and resumed sessions in Claude Code**

EndConversation, the tool Claude uses to end a Claude Code session, leaves a record of the ending in the session's transcript. The session's history is not deleted. Because the ending is recorded, resuming that session restores the lock that blocks new prompts. In non-interactive mode, resuming an ended session with the `-p` flag errors and exits with code 1, so a script doesn't read the ended run as a success.